An organization that wants its Claude Code cloud sessions to execute on machines it operates can deploy runner processes to carry them out. The feature behind this arrangement is called a self-hosted environment. The organization supplies the infrastructure and deploys the runners, and sessions routed to the environment run there. Availability is limited to Team and Enterprise plans, where the feature is currently a public beta.